**Instance role or service account of an SSH host in Claude Desktop on 3P**

A host's own instance role or service account is not a fallback credential for sign-in on the host, the mode in which Claude Code uses AWS or Google credentials kept on a Linux or macOS SSH machine. In SSH remote sessions of Claude Desktop on third-party (3P) 20.12914.0 or later, Claude Code doesn't use that role or account when the host has no AWS profile or Google credentials file that fits the configuration. Each user still has to prepare the host in a terminal there.